**Who hears about a browser failure, Claude or your code?**

That depends on where the failure happened. If a page times out or an element is missing while your application drives the browser, you describe the problem in a tool result flagged `is_error: true`, and Claude can read it and adjust. If the request itself is badly formed, such as a toolset entry with an unsupported option, the Claude API refuses it up front with `invalid_request_error`, and your code has to fix it. Both paths exist for the browser use tool, `browser_toolset_20260801`.